**Q: I administer Claude Desktop on third-party (3P) and would rather not hand-edit config lists. Can I switch off only web search somewhere in a UI?**

You can. Open the **Capabilities** page and turn off the **Web search** switch. The switch is in the Enterprise Admin Console, and it is also in the in-app configuration window if you run Claude Desktop 20.10192.0 or later.

Turning the switch off adds `WebSearch` to `disabledBuiltinTools`, the list of built-in tools that the app removes, so you don't have to write that entry yourself. The switch removes Web Search alone, which means Web Fetch, the tool that retrieves a specific URL, isn't removed by it.